# Troubleshooting: "Claude asked me to sign in again while I was using it"

**Symptom.** A member of an organization with an Enterprise plan or a Console account is directed to sign in to Claude again, despite regular use.

**Likely explanation.** The organization has turned on Shortened session length, a session duration control that sets a maximum session length for all of its users. When the period is over, signing in again is required regardless of how active the user has been. These situations can produce the prompt.

*The setting was just enabled.* Sessions that were already older than the selected duration expire immediately on enablement. Other active sessions last no longer than that duration, and each affected user is sent to sign in.

*An admin shortened the duration.* A new value can be selected from the dropdown at any time. With a shorter value, sessions older than it end at once, and sessions due to expire beyond it get an earlier expiration.

*The sign-ins come sooner than the organization's limit suggests.* Check whether the user belongs to more than one organization. One session is shared across all of a user's organizations, so when their durations differ, the shortest one applies. A person in one organization with a 28-day limit and another with a 7-day limit has sessions that expire after seven days.

**Resolution.** The user signs in again. In the multi-organization case, lengthening the 28-day organization's setting would not help, because the most restrictive setting takes precedence.